Skipping the full end-to-end eval is the suggested way to save tokens when working through Anthropic's Retrieval Augmented Generation (RAG) notebook for Claude. A complete evaluation pass can also be slow, and whether it hits rate limits depends on the usage tier in effect. These cautions apply to the evaluations in the Claude Cookbook RAG guide from July 2, 2024, which were designed to resemble a production evaluation system.